The best uses of the capability-first approach fall into five groups: complex reasoning tasks, scientific or mathematical applications, tasks that require nuanced understanding, applications where accuracy outweighs cost considerations, and advanced coding along with high-autonomy agentic work. The approach means starting with a highly capable Claude model and optimizing for efficiency afterward. On Claude Platform the initial implementation under this approach uses Claude Opus 5.6.